**Q: I'm not a lawyer, just someone representing myself in a case. My impression is that the CourtListener plugin for Claude is meant for people like me as well as for attorneys. Have I got that right?**

You have. The CourtListener listing in the Claude marketplace names pro se litigants, meaning people who represent themselves in court, among the users it is suited for. The full list is attorneys, legal researchers, journalists, academics and pro se litigants. The listing ties these groups together by a shared need, describing them as people "who need fast, reliable access to primary legal sources." The plugin connects Claude to CourtListener, the legal research platform of the nonprofit Free Law Project.